An irrigation company's agent can request that a field valve be opened. The handler code is three lines long: see the request, open the valve, report back. A reviewer asks what stops an unwanted request from watering the wrong field.

In Claude Managed Agents (beta), that valve function is a custom tool, and custom tools are executed by your own application. Permission policies, which control which tool calls can run, cover custom tools alongside the agent toolset and MCP toolsets. Because the application does the running, it should check each custom tool call's outcome before it runs the tool.

The default matters here too. In the API, custom tools get `always_allow`, so their calls pass without a check. The other policy types are `always_ask`, where each call waits for approval, and `auto`, where the server allows, denies, or asks.